**Should I cap how many violations Claude may report per batch, like "flag the worst three"? What does Anthropic's prompt say?**

Anthropic's prompt sets no cap. Its Python batch moderation example, which sends many messages to `claude-haiku-4-5-20251001` in a single request, ends with a section headed "Important Notes":

```
Important Notes:
- Remember to analyze every message for a violation.
- Select any number of violations that reasonably apply.
- Do not include markdown formatting or code fences in your response.
```

The first line asks Claude to check the whole batch, message by message. The second leaves the count open, with reasonable applicability as the test. The third concerns output format, since the code parses the reply as JSON.